The Python version floor for `anthropic` 1.x, the SDK for calling the Claude API from Python, is 3.10. Any project adopting 1.x has to run on 3.10 or a later release. A 3.9 floor can be found by searching for `requires-python`, `python_requires`, `python-version`, `py39` and `3.9` in manifests, CI config, `tox.ini`, `noxfile.py`, `.python-version` and `Dockerfile`.